**The person already approved on Claude's page. Isn't our own permission screen redundant, and what would it even show?**

It answers a different question, so always show it. Claude's approval page covers who the person is, while your permission screen is where they let an OAuth client access their account with you. Anyone can append `idp_hint=claude` to a URL, so the parameter tells you nothing reliable about the person or the client.

In this beta connector flow, display three details:

- The client's name
- The host of the client's `redirect_uri`
- The email address of the person's account with you

The first two reveal a client that isn't Claude. The email address lets the person spot a wrong account.